The Claude API and Claude Models on Google Cloud (Anthropic managed) share one model list for async tools in Claude Managed Agents, the beta option under which tool calls run without holding up the agent. The 14 models, by family:

- Fable: Claude Fable 5.2, Claude Fable 5.1, Claude Fable 5
- Mythos: Claude Mythos 5.2, Claude Mythos 5.1, Claude Mythos 5
- Opus: Claude Opus 5.6, Claude Opus 5.5, Claude Opus 5, Claude Opus 4.8
- Sonnet: Claude Sonnet 5.6, Claude Sonnet 5.5, Claude Sonnet 5
- Haiku: Claude Haiku 5.5